**`stop_reason` and the value `"tool_use"`**

The `stop_reason` field on a Claude API response message tells an application whether Claude wants a tool to be run. It is set to `"tool_use"` when Claude decides that it needs to call a tool. Inside a Python loop that repeatedly calls Claude, testing this field gives a clean exit condition, because any other value means no further tools are needed. Here `response` is the message returned by the API:

```python
if response.stop_reason != "tool_use":
    break  # Claude is done, no more tools needed
```